**Does a new HubSpot connector in Claude Tag start switched off?**

*My plan was to save the HubSpot connector now and turn it on later just for the sales channels. It stays inactive until I assign it somewhere, right?*

No, and the order matters here. In Claude Tag, the first credential you add for a service such as HubSpot from the **Claude's connectors** tab is on in every workspace and channel the moment you save it. Clicking **Connect** is what saves it, and Claude can pull HubSpot pipeline, deal, and contact data in any channel where the connector is on. Because you want it limited to the sales channels, look into where a new connector applies before you save, not afterward.